**Q: What exactly belongs in the Data Note of a prep doc from the Claude for Financial Advisors pre-meeting skill?**

The Data Note gives provenance for everything below it. It lists the sources and their as-of dates, the total the figures are computed on, and the positions that total excludes. It names the household's reference (such as its IPS band) once, in the form that every figure carrying a reference reuses, including those in the Executive Summary. Three items are conditional. The saved portfolio the analytics ran on appears only if they ran. The research read's Sources lines appear, as returned, only if that read ran. A fee-basis line appears only when a read carrying the analytics platform's own advisory-fee assumption is included.